**Following one bash command from response to reply**

This trace uses the Python SDK, the model `claude-opus-5-6` and the tool definition `{"type": "bash_20250124", "name": "bash"}`. The user has asked for a list of the Python files in the current directory.

*Stage 1: the response arrives.* Its `stop_reason` is `tool_use`, and its content includes a `tool_use` block with the id `toolu_01A09q90qw90lq917835lq9` and the input `{"command": "ls *.py"}`.

*Stage 2: the application dispatches it.* In this code, `bash_session` is the application's own wrapper around one long-lived bash process.

```python
tool_results = []
for content in response.content:
    if content.type == "tool_use" and content.name == "bash":
        if content.input.get("restart"):
            bash_session.restart()
            result = "Bash session restarted"
        else:
            command = content.input.get("command")
            result = bash_session.execute_command(command)
        tool_results.append(
            {"type": "tool_result", "tool_use_id": content.id, "content": result}
        )
```

The input has no `restart`, so the command runs and prints `analysis.py` and `process_data.py`. Had `restart` been set, the wrapper would have killed the process, waited for it and started a new one, and the result would be the confirmation text. The loop builds exactly one `tool_result` per `tool_use` block.

*Stage 3: the output goes back.* A second `client.messages.create` call uses the same `tools` value and three messages: the user's question, the assistant turn with the `tool_use` block, and a single `user` message holding everything in `tool_results`.

*Stage 4: repeat or finish.* The next response contains either another command for the same session or the final answer. Stages 2 and 3 recur while `stop_reason` remains `tool_use`.

Longer jobs are this cycle run several times. A task that runs `pip install requests`, writes `fetch_joke.py` with a heredoc and executes `python fetch_joke.py` makes three passes, and the last one finds the file because the session kept its state.